The tunnel stack for Claude Enterprise MCP tunnels, the deployed software that includes a proxy and a setup component, has two setup paths for a new install. The Helm path covers Helm, Argo CD, `kubectl apply` and Kustomize. The Docker Compose path deploys on a Linux host. Follow whichever setup you pick from its start. Note that `kubectl apply` and Kustomize require your own server certificate, which you issue, check and renew.